**Restart from here** in Cowork resends the whole message unchanged, so it won't clear content that Inference hooks denied. (Inference hooks let a Claude Enterprise organization's AI security server block a request before inference.) Editing is the fix when the denied message is the user's latest one, with the caveat that the edit resends attached files. For content located in a file or in an earlier message, the user selects **New task**.